**Q: What should I be disposing when I save a Claude Files API download in C#? A reviewer flagged my version for leaving things open.**

Three things: the response, the content stream and the output file. The pattern in the Anthropic C# SDK gives each its own declaration:

```csharp
using System.IO;
using Anthropic;

AnthropicClient client = new();

using var download = await client.Files.Download("file_011CNha8iCJcU1wXNR6q4V8w");
await using Stream body = await download.ReadAsStream();
await using FileStream target = File.Create("output.csv");
await body.CopyToAsync(target);
```

The `HttpResponse` from `Download` takes `using var`, while the two streams take `await using`. `CopyToAsync` then writes the content to `output.csv`. Only the `System.IO` and `Anthropic` namespaces are required. The call needs SDK 12.41.0 or later and no beta header.